**Our case has a real soft spot. I assumed a client status update from the legal-clinic plugin would mention it so the client isn't surprised. Right?**

It is meant to leave that out. The `status` skill in Anthropic's legal-clinic plugin (anthropics/claude-for-legal) tells Claude to keep three things out of client-facing updates: legal analysis such as the IRAC (issue, rule, application, conclusion) reasoning, jargon, and weaknesses in the client's case. The skill allows that a time may come to have the conversation about weaknesses, but it treats that as a call for the supervising professor, not something a status update should settle. Raise the soft spot with your professor instead.